Reassigning the owner of any Claude Security project, or managing every project in a workspace even when it is archived or was never shared with the member, can be opened up to members who already have "Triage all projects". The organization setting that controls this is called "Manage all projects". To see when it was changed, look through the `updates` of organization settings activities in the Compliance API feed for `claude_security_manage_all_projects_enabled`.

```json
{
  "type": "claude_security_manage_all_projects_enabled",
  "previous_value": false,
  "current_value": true
}
```